Entra Workload Identity links a Kubernetes service account to a user-assigned managed identity. It is the Microsoft Entra path of Workload Identity Federation (WIF) for Claude API workloads in Azure Kubernetes Service (AKS) pods. Kubernetes projects a service account token into the pod, and the AKS cluster's OpenID Connect (OIDC) issuer signs it. Microsoft Entra did not issue that token, so a workload on the Entra-mediated path needs a two-hop exchange: it obtains an Entra-issued access token first and uses that as the identity token for Anthropic.